`/tax-prep` is the first stop for any tax request in Anthropic's Small Business plugin. It confirms that the books are closed and reconciled, and only then runs the tax-season-organizer skill. Direct use of tax-season-organizer is reserved for cases where the owner says the period's books are already closed, with requests such as "books are closed, now do the 1099s," "run the quarterly estimate off the closed numbers," or "just the contractor W-9 list."